**Where to find connector file counts, tagged requests and plugin IDs (Java SDK)**

How many files were uploaded and downloaded through connectors appears in user analytics, added on 2026-12-18 with Anthropic Java SDK 3.25.0. The number of tagged requests per user appears in the analytics users report, added on 2026-12-16 with 3.24.0. IDs for plugins were added on that date too, with 3.23.0, and they belong to organization plugin analytics.